Resumed follow-up reviews run under tighter limits than the full baseline in the Claude Cookbook's scheduled repository reviewer (Python Claude Agent SDK, model `claude-sonnet-5`). A follow-up is allowed 14 turns and $0.20, against 20 turns and $0.25 for the first run. Spend may pass either budget before the run halts. The dollar figure is chosen by whether a session id is being resumed, selecting `FOLLOW_UP_BUDGET_USD` (0.20) or `FIRST_RUN_BUDGET_USD` (0.25) for `max_budget_usd`.

```python
max_budget_usd=FOLLOW_UP_BUDGET_USD if resume_session_id else FIRST_RUN_BUDGET_USD,
```